**Output styles (Claude Code 1.0.81)**

Output styles are a Claude Code feature that Anthropic released in version 1.0.81. The release included two new built-in styles, named "Explanatory" and "Learning", and the Claude Code changelog describes both as educational output styles. The release note points readers to the documentation page for the feature at https://code.claude.com/docs/en/output-styles.